**Permission rules that leave the prompt cache alone**

To forbid specific shell commands in Claude Code without touching the cached prefix (the start of the request reused by prompt caching), write a rule that gets evaluated at call time. A scoped deny rule does this:

```
Bash(rm *)
```

Every allow rule and ask rule works the same way, and none of them alters which tools are visible to Claude. Shutting off a whole tool takes a deny rule that matches in the tool-name position: a bare name, the equivalent `Bash(*)`, or a glob like `"*"`. The glob `"mcp__*"` does this for MCP tools only.